Priya builds an assistant for a property-management firm. Her agent has six tools that her own code runs, and five of them return useful links that Claude should open. The sixth returns tenant comments full of stray links to nowhere, and she would rather not list the five good tools by hand.

Claude Managed Agents (beta, header `managed-agents-2026-04-01`) handles this in `POST /v1/agents`. The web_fetch tool's `url_sources` setting decides where fetchable URLs may come from, and its `except` form lets every tool's results contribute apart from the tools named:

```json
{
  "type": "agent_toolset_20260401",
  "configs": [{
    "name": "web_fetch",
    "url_sources": {
      "client_tool_results": {
        "type": "except",
        "tools": [{"type": "tool_reference", "name": "read_tenant_comments"}]
      }
    }
  }]
}
```

Under `client_tool_results`, each name must be a custom tool in the same `tools` array. The list takes 1 to 128 entries, each with a different name. An empty list is rejected, so if Priya later wants to exclude nothing, she writes `"all"`.